After swapping a bearing on a pump, a maintenance technician named Lucía wants to leave a note on the pump itself in TDengine IDMP and read what others wrote there earlier. Last month an alarm had its own notes attached, and she doesn't want the two sets mixed up.

The TDengine IDMP Plugin, listed in the Claude plugin marketplace, includes a skill for this called `idmp-annotation`. It is used to read and write element annotations. In Lucía's case the pump is the element, so reading shows her the earlier notes and writing adds her own.

Her worry about mixing is part of the skill's stated purpose. `idmp-annotation` works "while keeping element annotations separate from event annotations." Element annotations and event annotations are treated as two different kinds, and the reading and writing this skill is described as doing concerns the element kind.